**Glossary: thinking and caching terms in Claude API requests (TypeScript SDK)**

**Adaptive thinking.** The extended thinking mode requested with `thinking: { type: "adaptive" }`. It is the mode to use on Fable / Mythos 5/5.1/5.2, Opus 4.6+ and Sonnet 4.6+.

**`budget_tokens`.** The token allowance in the fixed-budget form of extended thinking, written `thinking: {type: "enabled", budget_tokens: N}`. This form belongs to older Claude models. N cannot go below 1024 and has to stay under `max_tokens`. Opus 4.6 and Sonnet 4.6 mark the parameter as deprecated rather than removed, and code for those two models should use adaptive thinking.

**`display`.** A field inside the `thinking` object that opts in to thinking text. Its default is omitted on Fable 5/5.1/5.2, Mythos 5/5.1/5.2, Opus 4.7+ and Sonnet 5+, so `block.thinking` is an empty string there unless the request sets `display: "summarized"`.

**Effort.** The setting `output_config.effort`, with five values: `low`, `medium`, `high`, `xhigh` and `max`. Claude Opus 5 defaults to `high`. Claude Opus 5.6, Claude Sonnet 5.6 and Claude Opus 5.5 default to `medium`.

**`cache_creation_input_tokens`.** A counter in `response.usage` for the tokens that a request wrote to the prompt cache. Writes cost roughly 1.25x.

**`cache_read_input_tokens`.** The `response.usage` counter for tokens that the prompt cache served. Reads are billed at a reduced price, which depends on the model.

**`input_tokens`.** The `response.usage` counter for uncached tokens, which are charged at full cost.